Before writing any upload code for a plant nursery's care-advice tool, a PHP developer goes looking for the opt-in flag they assume is needed to store documents for Claude. There is no flag to add.

The Claude Files API, which stores uploads that messages can refer to by ID, is out of beta. Code written with the Anthropic PHP SDK calls `$client->files` directly and sends no beta header:

```php
use Anthropic\Core\FileParam;

$file = $client->files->upload(
    file: FileParam::fromResource(fopen('succulents.txt', 'r'), contentType: 'text/plain'),
);
```

One condition applies: this form needs SDK version 0.43.0 or later. The developer checks which release the project has installed and upgrades first if it is older than that.